Section 6, "Support and Warranties," of the Individual Contributor License Agreement v2.2 for the Anthropic SDK for Rust covers whether contributors must support what they submit. The agreement is the file CLA.md in the GitHub repository anthropics/anthropic-sdk-rust. It states that contributors are not expected to provide support for their Contributions, meaning original work they intentionally submit to Anthropic, PBC, except to the extent they wish to. A contributor may provide support for free, for a fee, or not at all.